**Q: My colleague's Claude Tag setup had a GitHub step. Will mine, and do I have to finish it? I don't run our GitHub org.**

Step 2 of setup for Claude Tag (Claude working in your team's Slack) is Connect GitHub, and it appears if your GitHub organization doesn't yet have the Claude GitHub App. An owner of your GitHub organization installs the app at that step, so you would need that person. You don't have to wait for them, though. Connect GitHub can be skipped during setup, and you can install the app and grant repositories later. Even when the step is completed, it only installs the app. Repositories are granted afterward on the Claude Tag admin page.